Keeping prompts in a particular place is configured differently on AWS and on Microsoft's platform. For Claude Sonnet 5.6 on Amazon Bedrock, location follows from the model ID: requests stay in one geography only under that geography's prefix, whereas `global.anthropic.claude-sonnet-5-6` can be routed anywhere in the world by AWS. Look up which prefixes the model takes, since yours may be missing. For Claude Sonnet 5.6 on Microsoft Foundry, location is picked during deployment, through the setting called the hosting option.